**Worked example: parsing a cited Claude API response line by line**

A Messages API request supplied the plain text document "The grass is green. The sky is blue." with citations enabled and asked for `grass_color` and `sky_color` as "field: value" lines. The response:

```json
{
  "content": [
    { "type": "text", "text": "grass_color: " },
    { "type": "text", "text": "green", "citations": [
      { "type": "char_location", "cited_text": "The grass is green. ",
        "document_index": 0, "document_title": "My Document",
        "start_char_index": 0, "end_char_index": 20 } ] },
    { "type": "text", "text": "\nsky_color: " },
    { "type": "text", "text": "blue", "citations": [
      { "type": "char_location", "cited_text": "The sky is blue.",
        "document_index": 0, "document_title": "My Document",
        "start_char_index": 20, "end_char_index": 36 } ] }
  ]
}
```

Taking the blocks in sequence, the first two join into `grass_color: green`. The third block opens with a newline, which starts line two, and the fourth completes it as `sky_color: blue`.

Each `citations` array attaches to whichever lines hold part of its block's text. Here the cited blocks contain only the values, so each line receives one citation. A cited block can also be an entire line, and the same rule covers that case.

Splitting at the first colon and trimming spaces yields `grass_color` with `green` and `sky_color` with `blue`. Had the response ended with a note, the parser would drop it, either for lacking a colon or for having a name outside the requested fields.

The type `char_location` marks a citation into plain text. Its character indices start at 0 and the end is exclusive, which explains why the first range ends at 20 and the second starts at 20 without overlapping. Page numbers (1-indexed) and content block indices (0-indexed) also use exclusive ends.